An unexplained failure to register a webhook endpoint goes to the Anthropic account team, but only as the second step. A platform that offers Enterprise Frontier Safeguards (EFS) to its customers on Claude Platform, and that gets status 403 or 404 on the registration, starts by seeing whether the failure is already covered among the documented organization webhook errors.